**Research** can be started in two ways in unified Claude, where chat and Claude Cowork share one conversation. The first is a command that you type in the message box:

```
/deep-research
```

The second uses the menu: click the **+** button below the message box, then choose **Research** from the options.